**If I try `axt-verify events FILE` on an export, will it mess up the state that my scheduled job relies on?**

No. `events FILE` does not touch the state file and does not read the Activity Feed. It takes Access Transparency events that you already hold and proves that each is still committed in the transparency log (in beta) under the current checkpoint, the signed statement that commits to every entry so far.

It is one of three checking commands in Anthropic's `axt-verify`. `run` does the full check: checkpoint, append-only proof, and the events on the feed. Schedule that one at least daily; hourly is reasonable. `checkpoint` is narrower and performs only the checkpoint and append-only steps.